**I'm new to this and assumed the helpdesk has to call my code for Claude to route a ticket. Can my code go and get the tickets itself?**

It can, and that design is called pull-based integration. Your code pulls the latest tickets from the support ticket system on a schedule that you set, and it routes them at pull time. The helpdesk calling your code is the other design, push-based, in which a webhook event from the ticketing system triggers your routing service. With pulling, the timing of Claude's classification and routing follows your schedule, so the frequency matters. You still need to wrap the routing script in a service, and the choice depends on which APIs your ticketing system provides.